**We have financial models written in Python already. Can a Claude Agent SDK agent run them, or do I have to rewrite that logic as prompts?**

The agent can run them directly through the Bash tool. As the Claude Cookbook tutorial "The chief of staff agent" (September 12, 2025) explains, executing Python scripts is one of the things Bash allows. That gives the agent access to procedural knowledge, complex computations, data analysis and other integrations that go beyond its native capabilities.

Running financial models is one of the good scenarios the tutorial names, together with processing data files and generating visualizations from that data. Its examples include `financial_forecast.py`, which models ARR growth scenarios, and `hiring_impact.py`, which calculates how new engineering hires affect burn rate, runway and cash position.